**Questions and answers: changing the model for one Managed Agents session**

Claude Managed Agents is a beta API (header `anthropic-beta: managed-agents-2026-04-01`). An *agent* is a stored configuration, and a *session* is a run that points at one.

*Can a CreateSession request carry `model` or `system` at its top level?*
No. `model`, `system`, `tools`, `mcp_servers` and `skills` belong to the agent. A session can change them only through the overrides form of its `agent` field.

*What values can `agent` hold?*
There are three. A plain string such as `"agent_abc123"` is shorthand for the latest version. An object `{type: "agent", id, version}` names a version. An object `{type: "agent_with_overrides", id, version?, ...}` adds overrides of those five fields, and `version` is optional there.

```json
{
  "agent": {
    "type": "agent_with_overrides",
    "id": "agent_abc123",
    "model": { "id": "claude-opus-5-6" }
  },
  "environment_id": "env_abc123"
}
```

*How far does an override reach?*
Overrides are session-local, so they hold for the session being created.

*The agent sets `effort`. Does the session above use that value?*
It does not. The agent's own `effort` is not carried into a `model` override, so this session runs `claude-opus-5-6` at that model's default effort level. Writing `effort` inside the override object is how to choose a level, and that value is applied.

*Is `inference_geo` treated the same way?*
An `inference_geo` placed in the `model` override takes effect. Leaving it out, as the request above does, clears the agent's `inference_geo` pin for this session. To keep the pin while overriding the model, repeat the value inside the override.